An auditor reviewing a market maker's holdings counts 130 combinations of token and wallet and wants to be sure none is left out of the cost figures.

The tres-cost-basis skill in the TRES Finance plugin for Claude Code reads cost basis results through the `assetBalance` query, one page at a time. The first call uses these variables:

```json
{"limit": 50, "offset": 0}
```

The response includes `totalCount`. If `totalCount` is greater than 50, the skill tells Claude to increment `offset` by 50 and fetch again until all results are retrieved. For the auditor's 130 rows, that means three calls, with `offset` at 0, 50 and 100 and `limit` staying at 50. A `totalCount` of 50 or fewer needs only the first call.